Suppose a Claude Agent SDK app never sets a permission mode, the global setting that controls Claude's tool use. With Claude Code v2.1.302 or later, the starting mode then depends on the app's settings files: if the app gets a mode from `permissions.defaultMode` there, that mode is used. When neither the app nor those settings supply one, the session starts in the mode called `default`.